**The platform check on a fallback credit token**

`was issued on a different platform` identifies a fallback credit token that reached a platform other than its issuer. The complete 400 `invalid_request_error` message is:

```text
fallback_credit_token: was issued on a different platform
```

Fallback credit (beta header `fallback-credit-2026-07-01`) is offered on the Claude API, Amazon Bedrock, Claude Platform on AWS, Claude Models on Google Cloud and Microsoft Foundry, but the token from a refusal doesn't carry over from one to another. Send the retry to the issuing platform, or drop the token from it.